**Q: An open conversation has to be edited, no way around it. Can Claude Opus 5.6 skip the old reasoning rather than reject the request?**

Yes, as a stopgap. Claude Opus 5.6's prefix check fails when the `system` prompt, `tools`, or messages before a returned thinking block have changed. To have the API drop the failing blocks, make two changes. Send the header `anthropic-beta: thinking-binding-controls-2026-08-01`, and put `block_binding` inside `thinking`, alongside `display` if you set it:

```json
{
  "thinking": {
    "type": "adaptive",
    "block_binding": { "prefix_mismatch_behavior": "drop_block" }
  }
}
```

Apply both to every remaining request in that conversation, since sending them on the first one alone isn't enough. Requests then succeed without the reasoning in those blocks, and dropping blocks can raise output tokens.